Finished work looks different for each kind of thread in a Claude Managed Agents multiagent session. A completed consultation terminates the advisor's thread, and the server archives a workflow run's threads by the end of the run, terminating them. A subagent that is done with its job simply becomes `idle`. As a result, the beta webhook `session.thread_terminated` is not a signal for subagent completion.